Carbon removal, superpollutant reduction, low-carbon energy, low-carbon fuels, and low-carbon materials are the fields that one agentic certification platform claims to gather in one place. That platform is Isometric. Its listing in the Claude marketplace describes the range and states that "Isometric brings them all onto a single platform."